**How can I tell the GitLab connection in Claude Tag worked?**

*Clicked Connect, no errors that I saw. What's the quickest check?*

There are two things to look for. First, GitLab should now be listed on the **Claude's connectors** tab under **Organization settings > Claude Tag**. Second, start a new thread in any channel where the connector is on and send:

```
@Claude what can you access from this channel?
```

GitLab should be among the things Claude returns. Use a new thread for this test, because new threads pick up the connector automatically. In a thread that was already underway, you need to ask Claude to use GitLab by name.